A build administrator discovers that a scheduled review agent ran out of budget, yet the job logged a success line because a broad `except` swallowed the error.

In the Python Claude Agent SDK, exceeding `max_turns` or `max_budget_usd` ends the run with a terminal error result, raised as `ResultError`. The Claude Cookbook recipe "Build a scheduled repository reviewer" catches that type around its `run_review` runner, prints one failure line with the stage, subtype, terminal reason and cost, and re-raises so the run stops.

```python
try:
    first = await run_review(repo=REPO_DIR, label="run-1", prompt=FIRST_PROMPT,
                             schema=FIRST_REVIEW_SCHEMA, max_turns=FIRST_RUN_MAX_TURNS)
except ResultError as exc:
    cost = (exc.data or {}).get("total_cost_usd")
    cost_str = f"{cost:.4f}" if isinstance(cost, (int, float)) else "n/a"
    print(
        f"REVIEW-CYCLE-INCOMPLETE stage=run-1 subtype={exc.subtype} "
        f"reason={exc.terminal_reason} cost_usd={cost_str}"
    )
    raise
```

A CLI process killed mid-run or a connection that never opens raises its own exception type, which escapes this catch. No failure line prints then, but the run still exits non-zero without its completion line.